**Responsibility map: what Claude does and what your application does with the memory tool**

Work with the memory tool, which stores information across conversations for Claude 4 and later models, is split between two parties. The tool is client-side: Claude requests operations, and nothing reaches storage until your code acts.

*Claude's part*

- Before starting a task, Claude automatically inspects its memory directory. A typical first request is a `tool_use` block with `"name": "memory"` and `"input": {"command": "view", "path": "/memories"}`.
- During the task, Claude stores what it learns in files under `/memories`.
- In later conversations, Claude reads those files to pick up earlier work.

*Your application's part*

- Provide the storage. Anthropic hosts none for this tool, so your infrastructure determines where and how memory is kept.
- Translate paths. `/memories` is a prefix, and your handler (the code that runs memory commands) maps it to something real, such as a per-user directory or database keys.
- Enforce the boundary. Every operation must stay inside `/memories`, which protects against path traversal, the use of a path to reach data outside the intended directory.
- Reply to each request with a `tool_result` block whose `tool_use_id` equals the `id` of the `tool_use` block it answers:

```json
{
  "type": "tool_result",
  "tool_use_id": "toolu_01C4D5E6F7G8H9I0J1K2L3M4",
  "content": "..."
}
```

- Preserve continuity. A later conversation continues from the same memory under two conditions: the request sends the same `tools` entry, and the handler serves the same store. The entry is `{"type": "memory_20250818", "name": "memory"}`.